A data engineering manager named Tomás improves his Claude Code plugins most weeks. His twelve analysts copied the plugin folders months ago, and several still run old versions. He doesn't want to offer the plugins to the public. He wants his own group to have them and to stay current.

This is the case for creating his own Claude Code plugin marketplace, a directory or repository with a `.claude-plugin/marketplace.json` file that lists plugins and where to fetch them. Building one is the right choice when a group you choose, such as your team or your organization, should install your plugins and keep receiving your updates from a catalog you control. Tomás decides what the catalog lists, pushes it to a git host, and has each analyst register it in Claude Code and install from it rather than copy folders by hand.